`BucketOwnerEnforced` is the object ownership value that Anthropic's Terraform setup file for Enterprise Frontier Safeguards (EFS) assigns to a customer-held Amazon S3 bucket. Three more settings accompany it. Public access is blocked by all four flags, versioning has status `Enabled`, and default encryption uses `aws:kms` with the KMS key that the same file creates and `bucket_key_enabled = true`.

```hcl
block_public_acls       = true
block_public_policy     = true
ignore_public_acls      = true
restrict_public_buckets = true
```

Every one of these four resources carries `prevent_destroy = true` in its `lifecycle` block.